A used-car marketplace produces an inspection report for each listing. Claude calls the same eight tools every time, covering tires, brakes, mileage, paint and four more checks. The developer has read about letting Claude look tools up on demand and wonders whether to rebuild the pipeline that way.

Standard tool calling is the better fit here. The tool search tool on Claude Platform lets Claude search a catalog and load only the definitions it needs, which helps when a tool library is large or growing. Three cases favor skipping it: the app has fewer than 10 tools, every tool is used in every request, or the definitions total less than 100 tokens.

The inspection pipeline matches two of the three, with eight tools that all run on each request. Its developer keeps the eight definitions in the `tools` array, adds no search tool, and sets `defer_loading: true` on none of them.